**A prefix break that a downgrade postponed**

A prefix break, in preserved thinking on the Claude API, occurs when content before a replayed `thinking` block has changed. A downgrade to a model that cannot read the blocks can conceal such an edit for one request without removing it. On the next Claude Fable 5.1 turn the edit appears as an ordinary break, in a form set by `prefix_mismatch_behavior`. In `"error"` mode the request returns a 400. In `"drop_block"` mode the response reports `prefix_binding_mismatch`.